**Q: Our Linux bot joins Zoom meetings hosted by other accounts. I heard it needs authorization as of March 2026 and that OBF is the token to pick for bots. True?**

A: Yes on both counts, according to the Linux Meeting SDK guide in the Zoom plugin for Claude. Beginning March 2, 2026, apps joining meetings outside their own account must be authorized. The guide lists three tokens, and you use one of them in `JoinParam`, the parameters passed when joining a meeting:

- The **App Privilege Token (OBF)** goes in `app_privilege_token` and is recommended for bots.
- The **ZAK Token** (Zoom Access Key) goes in `userZAK`.
- The **On Behalf Token** goes in `onBehalfToken` and is for specific use cases.